**SEP-3398 transition rules for existing proposals**

The transition rules of SEP-3398, a Model Context Protocol (MCP) process proposal accepted 2026-10-14, keep existing upstream SEP pull requests valid. Each retains its number, discussion, and completed decisions, and authors do not need to close it and recreate it in a Working Group repository. Before its next formal review, however, a proposal must obtain sponsorship from a Working Group or the Core Maintainer group and enter the review queue. Proposals that were already accepted retain acceptance and must meet release-readiness requirements.